**"Install the SDK": how Anthropic SDK tracing setup begins**

Installing the SDK comes first when setting up OpenTelemetry with the Anthropic SDK. The step means adding the latest Anthropic SDK version, or upgrading an existing install to it. Instructions exist for eight languages: Python, TypeScript, C#, Go, Java, PHP, Ruby and Rust. The step has a conditional second part. Where the application doesn't use the OpenTelemetry SDK yet, that SDK is installed too, along with a console exporter, which prints spans.